**No repository** and **Start from scratch** are options in the repository selector at claude.ai/code; selecting one starts a Claude Code cloud session without a repository. The control that follows the repository selector sets the branch. Changing the branch there makes Claude start from a feature branch instead of the repository's default branch when you submit the task.